Boxes of family letters arrive at a genealogy service as scans: some in Polish, some in German, some in English, often hundreds per family. The developer has chained together a text extractor, a translator and a summarizer, and relatives' names get mangled at each handoff.

Three strengths of current Claude models match this work: image processing, multilingual tasks and long-context handling. Claude Fable 5.2, Claude Opus 5.6, Claude Sonnet 5.6 and Claude Haiku 5.5 all accept text and image input, have multilingual capabilities and produce text output. Each has a context window of 1M tokens and a maximum output of 128K tokens. The developer can send the scanned pages as image input through the Claude API, for example to Claude Sonnet 5.6 (`claude-sonnet-5-6`), along with a text prompt that asks for a family timeline written in English.